**Q: Ticket says "upgrade Opus 4.7 to 4.8" and I've blocked out a week for rewriting request code. Overkill?**

Probably, as far as request code goes. Claude Opus 4.8 has the same API surface as Claude Opus 4.7, and the move brings no new breaking changes. Both models support adaptive thinking only, and both have sampling parameters and `budget_tokens` (the manual thinking budget) removed. Code that already respects those rules on 4.7 respects them on 4.8.

The upgrade has two steps. Swap the model ID to `claude-opus-4-8`, then re-tune your prompts for the new model. Put the time you reserved toward that second step.